While testing a level-design assistant for a puzzle game, a developer sees the agent start rewriting the wrong level. He wants to stop it right away and give it a corrected brief that spans several lines.

He is attached to the Claude Managed Agents session through the terminal view of `ant beta:sessions connect` (ant CLI version 1.32.0 or later), so the keyboard covers both needs. Events are the inputs that the CLI sends to the session, and two keys produce the ones he wants:

- Esc interrupts the agent while it is running, with a `user.interrupt` event.
- Enter sends whatever he has typed as a `user.message` event.

Since Enter sends, he breaks lines with Alt+Enter or Ctrl+J. He presses Esc, types the brief using Ctrl+J between lines, and presses Enter once it is complete.